An agency builds chatbots for several restaurant chains, and each chain has its own Anthropic organization and its own API key. The agency's shared logging service records every Claude API call, but a developer there keeps a hand-edited spreadsheet that maps keys to clients, and it drifts out of date.

The Claude API already reports this. Since February 10, 2025, all API responses carry the `anthropic-organization-id` response header. Its value is the ID of the organization associated with the API key that made the request. The developer can read `anthropic-organization-id` from the HTTP response headers of each call and store it beside the log entry. Each record then shows which organization the key belonged to, straight from the response.